When the developer decides where a text is divided and citations refer to those divisions by block index, the Claude API is applying one citation model that two inputs share. One input is the `search_result` block, whose `content` array lists the text blocks and whose citations report an index range into it. The other is the custom content document, which belongs to Claude's Citations feature.